**How to use an MCP server's resources and prompts in Claude Code**

When Claude Code connects to an MCP server, it can list everything the server offers, as the Claude app also can. Tools, which take actions and fetch data, are passed to Claude. You can ask Claude to use one, but you can't run it yourself as a command. Resources (data such as a document) and prompts (saved messages) appear in menus, and these are the items you pick directly.

To attach a resource:

1. Type `@` in your message.
2. Pick the resource from the menu, for example an event agenda.
3. Write the rest of your message and send it. Claude Code adds the resource's contents to the message.

To send a prompt:

1. Type `/` to open the list of commands.
2. Pick the prompt. Some prompts have blanks for short values, such as a date.
3. Claude Code adds the saved message to the conversation.

Attaching is not the only way a resource reaches Claude. Claude Code includes built-in tools for listing and reading MCP resources, so Claude can find a resource and read it without your help. What attaching gives you is certainty: when you add a resource with `@`, you have made sure that Claude has it.

The same behavior carries a warning for people who build MCP servers. Since Claude can discover and read resources itself in Claude Code, anything Claude shouldn't read does not belong in a resource.